**One class name, two imports: `AnthropicBedrock` in Python and TypeScript**

`AnthropicBedrock` names the Claude client for Amazon Bedrock (`bedrock-runtime`) in two SDKs. Python imports it from `anthropic`; TypeScript gets it as the default export of `@anthropic-ai/bedrock-sdk`. Both call `client.messages.create` with `model`, `max_tokens` and `messages`. Models numbered 4.6 or lower do not support API version `2026-10-21`, the latest SDK's default, so install with `pip install -U "anthropic[bedrock]<2"` or `npm install @anthropic-ai/bedrock-sdk@0`.

```python
from anthropic import AnthropicBedrock

client = AnthropicBedrock(aws_region="us-west-2")
message = client.messages.create(
    model="us.anthropic.claude-opus-4-6-v1",
    max_tokens=256,
    messages=[{"role": "user", "content": "Hello, world"}],
)
```

```typescript
import AnthropicBedrock from "@anthropic-ai/bedrock-sdk";

const client = new AnthropicBedrock({ awsRegion: "us-west-2" });
const message = await client.messages.create({
  model: "us.anthropic.claude-opus-4-6-v1",
  max_tokens: 256,
  messages: [{ role: "user", content: "Hello, world" }]
});
```